**What happens to the Claude research rankings when stopped attempts count as failures?**

For my app, getting no answer is a failure. Do the bigger Claude models still lead if you score it that way?

Not measurably. Anthropic also scored all 50 tasks of its DeepResearch Bench II research subset with any refused or stopped attempt set to 0:

| Setting | Score |
| --- | --- |
| Claude Sonnet 5.5, `high` effort | 56.8% |
| Claude Opus 5.5, `medium` | 54.6% |
| Claude Fable 5.1, `low` | 54.7% |
| Claude Fable 5.1, `medium` | 56.6% |
| Claude Fable 5.1, `high` | 57.0% |

Relative to Claude Sonnet 5.5, Claude Opus 5.5 sat at -2.2 points (95% interval -7.6 to 3.2) and Claude Fable 5.1 at `high` at 0.2 (-5.5 to 5.9). The leads both models held on the 44 fully answered and graded tasks were no longer detectable.